**Q: Beginner here. Text was streaming nicely, then the turn ended with no token, and my saved message is missing the last part. Where did it go?**

It's outside `content`. In Resumable Messages (beta header `resumption-2026-10-08`), `content` holds only complete blocks. When the last response of a turn stops inside a block, that block is left out, and `content` can even be an empty list.

The partial output is in the response's `incomplete_content` field, or in the stream events of that block:

```json
"content": [],
"incomplete_content": [{ "type": "incomplete_text", "text": "The third step is to", "citations": null }]
```

You can show this output to the user unless `stop_reason` is `refusal`. The items in `incomplete_content` are for information only, so don't send them back in `messages`.